**Q: What starting settings would you give a Claude Sonnet 5.5 agent that picks up tickets and edits code over many tool calls?**

Choose the effort level by the ticket. Effort (`output_config.effort` in the Messages API) controls how many tokens Claude spends. For agentic coding and multistep tool use on Claude Sonnet 5.5, start at `medium` when the task is well specified, and move to `high` when it is harder or longer. The Claude API default is `high`, so `medium` has to be set explicitly. For agentic coding, also set `max_tokens` to 128,000, which is the model's maximum, and stream the response. The room matters because thinking counts toward `max_tokens`, even when the thinking content isn't returned.